**My plugin lives in `plugins/my-first-plugin` within our Claude Code marketplace repo and depends on a git submodule. Where should that submodule go so users get it?**

Put it inside the plugin's directory, somewhere under `plugins/my-first-plugin`. For a plugin in a subdirectory of the marketplace repository, Claude Code v2.1.295 or later fetches the submodules located inside the plugin's directory, along with a submodule that contains that directory. The fetch happens when someone adds your marketplace and Claude Code clones the repository.

The same rule tells you what to do with a submodule the plugin doesn't need: keep it outside the plugin's directory, so it stays out of what Claude Code fetches for that plugin.